Token lifetime in Workload Identity Federation is computed at each exchange of an identity provider (IdP) JWT for a Claude API access token. Anthropic takes the lesser of the rule's `token_lifetime_seconds` (default 3,600 seconds) and twice the JWT's remaining lifetime, and never goes below 60 seconds. Raising `token_lifetime_seconds` cannot push the token beyond the JWT-based bound. That bound keeps the Anthropic token from outliving its upstream identity by more than a small margin.